To get input into an existing Claude Managed Agents session (beta, Claude API), a client lists the events in an `events` array in the request body and places the session's id string in the URL path as `session_id`. That operation is called Send Events, and it is a POST to `/v1/sessions/{session_id}/events`. A body that delivers one user message looks like this:

```json
{
  "events": [
    {
      "type": "user.message",
      "content": [
        { "type": "text", "text": "Where is my order #1234?" }
      ]
    }
  ]
}
```